Most mistakes in Claude Cowork trace back to a hasty approval rather than a safeguard that failed: someone clicked through a confirmation describing a slightly different action from the one they had in mind. Reading each prompt when it appears, and approving it deliberately, guards against this. For tasks that involve sending, posting or sharing, users should also remain in the mode called "Ask before acting."